**Surviving restarts when the upstream remembers its place**

Amara wraps Stripe in an MCP server so an agent can follow payments for her online shop. She forwards each incoming notification as it arrives, but a weekend restart left a hole in what the agent saw.

The non-normative server SDK guidance of SEP-3415, the MCP Events extension (Final, created 2026-10-05), points to a better fit. Her approach is an emit-only event type, whose cursor lives in process memory and dies with the server. Some upstreams offer a durable cursor of their own: Gmail `historyId`, Kubernetes `resourceVersion`, Stripe `/v1/events` or a Kafka offset. For these, authors SHOULD prefer a check function, which takes a cursor and queries the upstream directly for changes since that point. The upstream's cursor becomes the MCP cursor, so polling resumes after a server restart without gaps. Amara rewrites her event type to query `/v1/events`.